The Planday integration for Claude, offered in early access, is described by its marketplace listing as a way to save time and streamline daily operations. It does this, the listing says, by bringing workforce insights directly into the workflow, so that users ask for what they need rather than switching tabs. Three illustrative requests are given: checking who is on shift next Saturday, seeing an employee's remaining annual leave balance, and verifying an employee's working-time compliance before booking that person's next shift.